# Worked example: answering an EFS Safety Case on Amazon Bedrock

A platform that serves Claude to end customers through Amazon Bedrock holds the S3 bucket for Example Co, an end customer enrolled in Enterprise Frontier Safeguards (EFS). EFS keeps retained prompts and responses in customer-controlled storage. Automated review finds possible misuse in Example Co's traffic and opens a Safety Case, which arrives as a Case file under `review-cases/` listing the flagged transcripts.

**Who acts.** The party holding the bucket should respond. Here that is the platform.

**The deadline.** The response is due within 7 calendar days of the Case's arrival, so weekends count.

**The investigation.** A reviewer reads the flagged transcripts, investigates and concludes that no policy was broken.

**The response.** The reviewer writes a file to `review-responses/CASE_ID.json`, putting the Case's ID in place of `CASE_ID`:

```json
{
  "schema_version": 1,
  "case_id": "<id from the Case file>",
  "submitted_at": "2026-12-17T19:12:40Z",
  "determination": "no_violation",
  "policy_categories": [],
  "verdicts": []
}
```

The reviewer considers adding a field for personal notes and decides against it. Only these six fields are allowed, and a response that contains any other is dropped.

**Had the finding been different.** For confirmed misuse, `determination` becomes `violation`. The reviewer then copies into `policy_categories` those categories from the Case that the investigation confirmed, four at most. When none of the Case's categories fits, the value to use is `other`.

**Had nobody answered.** If Example Co's Safety Cases went unanswered and Anthropic couldn't reach the platform, Example Co might lose access to the models that EFS covers. The platform would then contact its Anthropic account team to ask for that access back.